**Claude Mythos usage rules on the Pro plan**

Claude Mythos models, which every tier of the Cyber Verification Program (CVP) includes, follow the same usage rules as Claude Fable models. On the Pro plan, Mythos models are available only with usage credits. A Pro subscriber approved for Defense Access, the tier that Pro is eligible for, therefore needs usage credits in order to work with Mythos.